**Letting shoppers see the logic behind a Claude answer**

*Q: I'm building a checkout helper on the Claude API. When it says "apply the percentage discount before the coupon", people ask why. Is there a standard way to display the steps live, ahead of the verdict?*

A: Yes, the pattern is called streaming thinking summaries. Thinking is the reasoning Claude can do before it answers. With this pattern, your app streams a summary of that reasoning as it arrives and then streams the answer itself, so people can see how Claude got there. The Messages request sets `display` to `"summarized"` inside the `thinking` field, and your stream loop prints summary text apart from answer text. What users read is a summary of the thinking, and Claude can skip thinking on a request.